**Q: I inherited our Claude API admin scripts, and one of them gets back something called a `FederationIssuer`. What does that object represent?**

A `FederationIssuer` is a registered external OIDC identity provider. It records an outside IdP that your organization trusts for the RFC 7523 jwt-bearer grant. The Update Federation Issuer endpoint, `POST /v1/organizations/federation_issuers/{federation_issuer_id}`, returns this object. The field to watch is `issuer_url`, which must match the `iss` claim of the provider's JWTs exactly. For an issuer whose `issuer_url` is `https://token.actions.githubusercontent.com`, the `iss` claim has to be that same string, so copy the value precisely when you set or change it.